/call-summary is a skill in the Sales plugin for Claude Cowork. Given a folder of call transcripts, it clusters them into themes, and its output includes counts and quotes for those themes. It sits in the same plugin as /pipeline-review, which handles a different job: scoring account health from usage, tickets, NPS and the success plan.